The DevRev plugin for Claude, which connects Claude to a DevRev workspace, provides four tools for issues:

- `create_issue`
- `update_issue`
- `get_issue`
- `list_issues`

They are the first four entries in the tool list on the plugin's Claude marketplace page. As their names indicate, they cover creating, updating, getting and listing issues.